**Q: I assume binder-gauntlet's developability section stamps each design pass or fail?**

Not by default. Section 6 of Anthropic's binder-gauntlet dossier template allows no pass/fail language without a sourced threshold, and compares designs to reference proteins if you have them. It is a per-design table plus prose on recurring flags, covering:

- exposed liabilities, with interface membership
- pI (isoelectric point), net charge and the largest ± charge patches
- hydrophobic patch and SAP-like (spatial aggregation propensity) maxima for interface vs free surface
- aggregation-prone windows and protease-exposed sites
- stability/designability proxies
- a free terminus recommendation
- host, A280 and gene-synthesis notes
- interface His (histidine)
- intended format and its PK (pharmacokinetic) implication
- epitope density, if computed